The lead of a customer support team only cares about one Slack channel and asks a colleague to check, through Terraform, whether Claude is set up there, without pulling in every other channel of the workspace.

The `anthropic_beta_claude_tag_slack_channels` data source of the Anthropic Terraform provider has an optional String argument for this, `slack_channel_id`. It takes Slack's identifier for one channel of the workspace, as in the channel object's `slack.channel_id`, which starts with `C` or `G`. The channel object's own `id` is not the value to use.

```hcl
data "anthropic_beta_claude_tag_slack_channels" "support" {
  slack_workspace_id = "T0123ABCD"
  slack_channel_id   = "C0456EFGH"
}
```

With `slack_channel_id` set, the result holds that channel alone. When the channel is not set up in Claude Tag, the result holds nothing, so an empty result answers the support lead's question too.